A restaurant discovery app stores each menu that Claude reads, along with its address and the time it was read. Webpage menus look fine in the database, but PDF menus show up as long runs of gibberish.

A successful result from the Claude API's web fetch tool has the type `web_fetch_result` and three fields: `url` (the address fetched), `content` (a document block), and `retrieved_at` (when the content was retrieved). For PDFs, the document holds base64-encoded data:

```json
{
  "type": "web_fetch_result",
  "url": "https://example.com/paper.pdf",
  "content": {
    "type": "document",
    "source": {
      "type": "base64",
      "media_type": "application/pdf",
      "data": "JVBERi0xLjQKJcOkw7zDtsOfCjIgMCBvYmo..."
    }
  },
  "retrieved_at": "2025-08-25T10:30:02Z"
}
```

The app should branch on the `type` of `source`. When it is `"base64"`, decode `data` and save the PDF file. When it is `"text"`, `data` is already readable text.